Discernment is the 4D Framework for AI Fluency competency that means evaluating what AI gives back before acting on it. In Claude Academy's AI Fluency for Builders course, it covers builders' concerns about evaluating or trusting what AI produces. Discernment sits in the framework's inner loop with Description, and that loop guides daily AI interactions. The other two competencies are Delegation and Diligence.